# Worked example: Google Cloud tokens from the self-hosted Agent Proxy

A team wants its Claude Code sessions to call Cloud Storage and BigQuery, and also its own service at `example.com`, which expects an ID token. The self-hosted Agent Proxy can create both kinds of token as its own Google Cloud identity and attach them to requests for the listed hosts.

In the proxy's secrets file, an entry can set `identity` where it would otherwise set `material`. The team writes two entries:

```yaml
gcp-access:
  identity: gcp_access_token
  allowed_hosts: [storage.googleapis.com, bigquery.googleapis.com]
  scopes: [https://www.googleapis.com/auth/cloud-platform]
gcp-id:
  identity: gcp_id_token
  allowed_hosts: [example.com]
```

This file is now at its limit for these entries: one `gcp_access_token` entry and one `gcp_id_token` entry are the most it may hold.

**The `gcp-access` entry.** Requests to the two Google hosts get an access token. The `scopes` list restricts which scopes a request may ask for. It isn't the control for what the token can do, so the team limits that through the roles granted to the proxy's identity.

**The `gcp-id` entry.** Requests to `example.com` get an ID token. No `audiences` field appears, which means the token's audience has to be the host's own URL. Should the service expect another audience, the team would add `audiences`, which names, per allowed host, the only audiences that a token for that host may be for.

**Finishing up.** The team restarts the proxy, then adds custom connectors to a Claude Tag bundle on claude.ai with the credential types **GCP workload identity access token** and **GCP workload identity IAP**, entering each entry's hosts in **Allowed websites**.